**The key policy is where Anthropic's role gets access**

The key policy of an AWS KMS key is the place that must grant access to Anthropic's role when the key serves as a customer-managed encryption key (CMEK). Access granted through IAM instead of the key policy doesn't satisfy the check, and verification fails. To fix it, write the access for Anthropic's role into the key policy itself and verify the key again.